Lock files should change only through the package manager, according to the claude-automation-recommender skill in the claude-code-setup plugin. To enforce that in Claude Code, the skill looks for `Cargo.lock`, `Pipfile.lock`, `poetry.lock`, `pnpm-lock.yaml`, `yarn.lock` or `package-lock.json`, and if one is present it suggests stopping direct edits. The tool for this is a PreToolUse hook, one of the commands that Claude Code runs automatically in response to events.